# Test matrix: where Claude shows MCP elicitation requests

Elicitation lets a remote Model Context Protocol (MCP) server ask the person using Claude for input during a tool call, by form or by link. The table lists where Claude shows such requests on specification version 2026-07-28.

| Place | Condition |
| - | - |
| Chat on claude.ai, desktop app, mobile apps | The call declares the `elicitation` capability |
| Interactive Claude Code terminal session, or local session in the desktop app's Code tab | Server added to Claude Code directly |
| Local Code tab session, server added as a connector | The call declares `elicitation` |
| Claude Code extension for VS Code | Version 2.1.346 or later |
| Claude Code on the web (claude.ai/code) | Owner of the cloud session, with it open |
| Cloud session in the mobile apps' Code tab | Owner, session open, Anthropic-managed infrastructure |
| Claude Code projects thread, web or desktop app | Project owner, thread open, Anthropic-managed infrastructure |

The last two rows share the form and time limits of Claude Code on the web.

Mobile testing needs extra care. Update the app first, as older versions don't always show a request. In a mobile cloud session, a form with a `date`, `date-time` or multi-select field shouldn't be expected to return `accept`; `decline`, `cancel` or no second call are the cases to plan for. The Android app doesn't always show a form or link in a cloud session, so run that test at claude.ai/code.

Some places belong outside the matrix. Cowork, where it's separate from chat, shouldn't be expected to show requests. Non-interactive mode (`claude -p`), scheduled runs and unattended runs have nobody present to answer.